**Prototype on the Claude API, ship somewhere else: where is search results support identical?**

*Our demo uses `search_result` blocks in plain Messages calls and inside a managed agent. Which deployment targets keep both halves working?*

Two platforms match the Claude API here: Claude Platform on AWS and Claude Models on Google Cloud (Anthropic managed). On all three, `search_result` blocks are available in the Messages API and in Managed Agents, with all models.

The rules for each API travel with you. The Messages API accepts the blocks in tool results or directly in user messages. Managed Agents accepts them only in tool results, needs `citations` on each block with `enabled` set to `true`, and returns `agent.message` events without citations. Watch the Google name closely, because the Google managed version lists only the Messages API.